**Q: Nobody on my team deleted our channel's Claude Code agent, yet the Compliance API shows a `ccr_agent_deleted` activity for it. How do I tell what happened?**

Check `cascaded_from_agent_id` on that activity in `GET /v1/compliance/activities`. If it is unset, the agent was deleted directly. If it is set, the deletion was a cascade, and the value names the Slack workspace's dedicated Claude Code agent whose deletion attempt took this agent with it.

The field records an attempt, not a confirmed result. The parent's own deletion may have failed after the cascade committed, so the channel agent can be gone while the workspace agent survives. To confirm that the parent was deleted, look for a separate event whose `agent_id` equals the `cascaded_from_agent_id` value.